## Two limits of the Python runner object

The object returned by `client.beta.messages.tool_runner(..., stream=True)` in the Claude API's Python SDK (beta) has two limits that shape error recovery. It exposes no `params` read, so the conversation so far cannot be fetched from it. Once consumed, it also cannot be iterated again. An application that wants to resume after a failure therefore records each turn in a list of its own during iteration and starts a new runner from that list.

```python
history = [{"role": "user", "content": task}]
for stream in runner:
    message = stream.get_final_message()
    history.append({"role": "assistant", "content": message.content})
    # then check stop_reason and append the tool_result turn
```